Rewording a description helps with two different problems in a collection of Agent Skills for Claude. If a Skill is activating correctly less often than it used to, update its description or its instructions, which is the response to declining trigger accuracy. If Skills overlap and interfere with each other, narrow the descriptions or consolidate the overlapping Skills, which is the response to coexistence conflicts.